Boat owners message a marina's chat assistant to ask which berths are open tonight. The answer lives in the marina's reservation service, so the developer has been pasting a morning export into the system prompt. By afternoon the export is stale and the assistant's answers are out of date.

Tool use is the Claude Platform feature that fits. With tool use, a developer gives Claude tools that call external services and APIs from within the Messages API. For the marina, that means offering Claude a tool that queries the reservation service, in place of the daily paste. A second tool could reach a tide information API in the same way.

Staying on the Messages API suits this project, since it provides direct prompting access to the model and is best for custom agent loops and fine-grained control.